New documents can land in a deal's virtual data room (VDR) while counsel isn't looking. To catch them, the `corporate-legal` plugin from Anthropic's claude-for-legal repository includes an agent that, once a week by default, checks the VDR for fresh uploads, raises a flag on those falling into high-priority categories, and runs the status of the closing checklist. That M&A-module agent is called dataroom-watcher.